An actuarial trainee named Tomás gets the right answers on his probability exercises, yet when a colleague asks which way the result would shift if one input changed, he has to recompute before he can say anything. More worked problems have not fixed this.

His situation suits an interactive visual from Claude on Claude.ai: he can compute a formula correctly but cannot predict how the answer will move. That sense comes from handling the thing, changing one value and watching what follows. Tomás describes the gap in a chat and asks Claude to build something that he can manipulate. The approach works for regression, for probability, and for any formula that a learner can do without having a feel for it. It is quick enough to do in the middle of a study session, and once the idea clicks he moves on.